**Progress, Plans and Problems compared**

In the internal-comms skill of Anthropic's anthropics/skills repository, the 3P updates guide defines a team report that covers a stretch of time, almost always one week, and divides it into three parts. The parts differ in what they contain and in which days they look at.

| Part | What it reports | Time window |
|---|---|---|
| Progress | What the team accomplished, mainly things shipped, milestones achieved and tasks created | A week ago to today |
| Plans | What the team intends to do in the next period, focused on top-of-mind, high-priority items | Today through the next week |
| Problems | Anything slowing the team down | A week ago to today |

Two of the three parts look backward over the same week, and only Plans looks ahead. For Problems, the guide offers several examples of what slows a team: having too few people, bugs or blockers that prevent the team from moving forward, or a deal that fell through.

The three parts share the same writing rules. Each is limited to 1–3 clear sentences. The content should be data-driven and should generally include metrics where possible. The tone is very matter-of-fact rather than prose-heavy.